Claude Tag, which puts Claude to work in a team's Slack channels, is offered on two claude.ai plans: Team and Enterprise. It runs on Anthropic's first-party service only, so third-party deployments don't have it. The individual plans are excluded as well, and that covers Free, Pro, Max and Ultra. An organization that lacks an eligible plan can start a Team or Enterprise plan at claude.com/pricing.